Structured outputs, the Claude Platform feature that makes a response follow a JSON schema sent with the request, suit cases where Claude's answer needs the format of an API response. One such use is generating an API-ready response body in JSON that matches a schema, such as a body with `status`, `data`, `errors` and `metadata` fields.